An analyst who wants Claude to list Sumo Logic security insights by severity, entity or status, investigate them, and then change an insight's status or assignee relies on five tools. Retrieval goes through `insights___getAllInsights`, `insights___getInsight` and `insights___getInsights`, while changes go through `insights___updateInsightStatus` and `insights___updateInsightAssignee`. All five belong to the Cloud SIEM capability of the Sumo Logic plugin in the Claude marketplace.